**Q: If I keep a Claude Code cloud session busy all the time, can it stay on the same machine indefinitely? I thought only idle sessions got cleaned up.**

Activity doesn't preserve the VM forever. In an Anthropic-hosted environment, an idle session's VM pauses and can be reclaimed, but the VM of an active session is reclaimed too, no later than 30 days after that VM was created.

Plan long-running work around that limit. Reopening the session from claude.ai/code provisions a fresh VM and brings back the conversation, while files that lived only on the old VM don't return. In a session that can push to a repository, have Claude commit and push regularly.